Eighteen pets drawn in ASCII, with seven animations apiece, come with Anthropic's desk pet for Claude. The animations are named sleep, idle, busy, attention, celebrate, dizzy and heart. A user switches pets with the "next pet" item in the menu, which steps through them with a counter, and the selection is saved to NVS, where the device keeps its settings. The pets ship in the claude-desktop-buddy firmware.